A request for slides sometimes arrives in rough form, without a settled audience, purpose or scope. The Claude marketplace plugin Presentations & Slides Design - Automations.app includes a skill that its listing says converts such a request into a decision-ready brief. That brief sets out the audience, purpose and context, and also the deck type, output format and scope. The skill that does this is presentation-brief.